**Only the last step's output matters**

A property research agent lists homes in a postcode, fetches the sale history of each, then fetches each one's floor area, all to report the three cheapest per square metre. Every intermediate response lands in Claude's context and bills as input tokens, though none of them appears in the final reply.

Programmatic tool calling on the Claude API is built for such chains. The tool calls run from code, the code does the filtering, and only the filtered result enters the context. Here that would be three addresses with their figures, in place of dozens of raw records.

The feature's documentation reports 24% fewer input tokens on agentic search benchmarks, together with a higher score. Treat that number as directional and confirm it on the agent's own eval. The fit is chains whose intermediate results don't matter to the model.